**Q: If Claude Sonnet 4.6 was trained on data through January 2026, can I trust it on anything up to that month?**

Don't assume so. January 2026 is the training data cutoff for Claude Sonnet 4.6. The date to plan around is its reliable knowledge cutoff, August 2025, which marks the point through which the model's knowledge is most extensive and reliable.

When recency matters, every model in the current lineup has a later reliable knowledge cutoff:

| Model | Reliable knowledge cutoff |
| :-- | :-- |
| Claude Opus 5.6 | Oct 2026 |
| Claude Sonnet 5.6 | Oct 2026 |
| Claude Fable 5.2 | Jun 2026 |
| Claude Haiku 5.5 | Jun 2026 |

All four of these dates also fall after the Sonnet 4.6 training data cutoff.